Claude Managed Agents (beta) offers two GitHub integrations that work together. The first is a `github_repository` session resource, which mounts a repository into the session sandbox so the agent has a clone of the code. The second is the GitHub MCP server, an external tool server that the agent connects to for making pull requests. The MCP server is declared on the agent, and the repository is mounted when the session is created.